**What do I type in Cowork to get it to use the browser?**

Describe the task in plain language in Claude Cowork and say what to open in Chrome. A request might begin like this:

"Open the customer health dashboard in Chrome, pull every account showing yellow or red..."

You can continue with what you want built from those accounts, such as a one-page summary. Claude hands the browser steps to Claude in Chrome, which reads, clicks and navigates websites in Chrome, and then takes the data back to carry on with the task in Cowork. Sign in to the dashboard in your browser first if it requires authentication, as Claude can't log in for you.